The Commit Commands plugin in the Claude marketplace lists, among its key features, protection against accidentally committing sensitive files. Its listing gives `.env` as the example of such a file. The feature sits alongside change analysis, commit message generation and pull request descriptions.